**Work that continues after pressing Stop**

Lucía, a mobile developer, pressed Stop in a Code tab session and saw that a helper Claude had started was still working through her repository. She suspected a bug.

It is the behavior that Claude Desktop v3.1623.0 (2026-10-20) introduced for third-party (3P) deployments such as her agency's. Subagents, the helpers Claude starts to handle part of a task, were changed to run in the background in Code tab sessions, even when Claude asks for the foreground. As a result, they keep running after Stop, and Lucía should not read Stop as ending them.

That release added one more option: Claude can start a fork of the conversation as a subagent.